**A form builder that reshapes its schema on every call**

Consider a form-filling application that constructs a schema from each user's chosen fields before calling the Claude API. Every schema that differs from the earlier ones must compile before it can be enforced, so a wait meant to occur once keeps recurring. If the application also swaps formats partway through a conversation, it loses the prompt cache as well. The feature involved is structured outputs, and the low-latency way to use it is with fixed schemas and an unchanging tool set.